`POST /v1/oauth/token`, the endpoint where Workload Identity Federation (WIF) trades an identity provider's JWT for a short-lived Anthropic token, reports failures in the standard Claude API error shape. Its `400 invalid_request_error` response points to a badly formed request. The possible causes are a malformed `federation_rule_id`, a missing required field, or a `workspace_id` that is present but is neither a well-formed `wrkspc_...` ID nor the literal `default`. Check the `fdrl_` ID and the request body. For a bad `workspace_id`, the response message names the expected format.